"Is it doing anything?" a caterer writes to the maker of an invoice-reconciliation assistant. She asked it to match a month of supplier bills, and no words appeared while it looked up one record after another.

The assistant runs on Claude Fable 5.2, and the silence doesn't have to mean a bug. During a long turn, Claude Fable 5.2 can make a long run of tool calls with little user-facing text between them. It might also make its first tool call without saying what it's about to do. Both behaviors can show up after an upgrade with no code change.

The developer should check whether the carried-over prompt says anything about updating the user during long work. The matching advice is under "Keep users informed during long turns" in Anthropic's Prompting Claude Fable 5.2 guide.